Locating a U.S. patent-litigation case, a patent or a reexamination, and then looking into the parties, attorneys, law firms and judges, can be done in Claude through a marketplace connector. Inspecting a case's docket is part of the same offering. The connector is Ex Parte, which works with an Ex Parte Enterprise account that has MCP enabled and is subject to record permissions.